An admin writing guidance for Claude in Slack can decide where it goes by asking what it is attached to. Guidance about a place, meaning one workspace or one channel, goes in that workspace's or channel's instructions. Guidance that should follow a set of connectors to every place they are used goes into the Claude Tag bundle holding those connectors, in the bundle's **Instructions** section.